A backend developer sets up a new laptop, imports his export file into Claude Desktop on third-party (3P), and confirms that it is his own. A quick coding session from last week is missing, the one that he started without picking a directory. His projects also have none of their folders attached.

Both results follow from how the import treats folders. It doesn't connect any folder to a project or a task. It imports a Code session or a Code scheduled task only if the new device trusts that session's or task's folder. A Code session that was started without choosing a folder has a private folder, which the new device normally doesn't trust, so the import leaves that session out. Code sessions whose folders the new laptop trusts do come across.